**Calendar: February 2027 dates for a self-built transparency log verifier**

Three dates govern signature handling if you wrote your own verifier for the Access Transparency transparency log. The log is a beta feature, read through the Compliance API, that lets eligible customers prove no Access Transparency event was removed or altered. Its checkpoints are short signed statements that commit to every entry so far.

**Since 2026-08-17.** One key has been signing checkpoints: the `ecdsa_p256_sha256` key with key hash `1dff5fe4`. Its SHA-256 fingerprint is `1dff5fe420d49743fe444a04fc17f818eea856699dec2ebbc24df15602c74a58`, and its status is current signing key.

**Before February 5, 2027.** Ship any changes your verifier needs for two behaviors. It has to accept a checkpoint that has several signature lines. It also has to look at a key's `algorithm` and skip the key when that algorithm is unsupported, before any attempt to parse `verifier_key`.

**From February 5, 2027.** An `ml_dsa_65` key signs alongside `1dff5fe4`. Its key hash is `acf4766b` and its fingerprint is `acf4766bb0f726acbfadbd97c1234eaafdc2ff8442dbc7e56f4b8ac8528d336a`. Checkpoints served from this day have two signatures, one ECDSA and one ML-DSA-65, whereas earlier checkpoints have the ECDSA signature alone. The `log_keys` array returned by `GET /v1/compliance/transparency_log/keys` lists the ML-DSA-65 key once it starts signing, so do not expect to find it there ahead of time.

**February 12, 2027.** This date matters to verifiers that support ML-DSA-65. Such a verifier should require the ML-DSA-65 signature in addition to the ECDSA one, but until February 12 it should still accept a checkpoint that lacks it.